Exactly one model has beta status for Claude's computer use tool on Microsoft Foundry (hosted on Azure), and that model is Claude Haiku 4.5. Its status is the same wherever computer use is listed: desktop control with Haiku 4.5 is beta on the Claude API, Google Cloud (Anthropic managed and Google managed), Microsoft Foundry (hosted on Anthropic), Amazon Bedrock, Amazon Bedrock (bedrock-runtime) and Claude Platform on AWS. Every such request needs the beta header `computer-use-2025-01-24`. Haiku 4.5 should not be confused with Claude Haiku 5.5, which has computer use available outside beta on all of these platforms.